Say an agent in Claude Managed Agents is asked to produce a report, and the developer can spell out what a finished report looks like. The developer can state that target result for the session and supply a rubric with it. A separate grader then uses the rubric to check what the agent has done, continuing until the target is met. This pairing of target and rubric is called an outcome, and the feature is Outcomes.